**Q: Newbie question, sorry! After I pick a thinking type for Claude, is the configuration finished?**

Two things remain: display defaults and limits.

The `display` setting inside `thinking` governs how much reasoning you see, and its default varies by model. Many models use `"omitted"`, giving blocks with a signature and no text, while `"summarized"` asks for a summary. Two more values are in beta: `"updates"` needs `thinking-display-updates-2026-08-18`, and `"titles"` needs `thinking-display-titles-2026-12-01`. With `"titles"`, only streaming requests get titles, and not every block gets one.

A set of limits also applies to Claude API requests that use thinking, so review them before shipping. One rule that newcomers hit early is that adaptive thinking takes no token budget: sending `budget_tokens` returns a 400 error, so remove it and set effort instead.